**We never gave our new hire a personal spend limit in Claude Enterprise, yet he has one. Where is it coming from, and can I edit it over the API?**

He is inheriting it. A Claude Enterprise member with no per-user override (a cap set for that one person) takes the default from their group, their seat tier or the organization. You can't change those defaults with the Spend Limits API, since per-user overrides are the only thing it writes. Group, seat-tier and organization-level defaults are configured in claude.ai Organization settings. If you want a different number for him alone, `POST /v1/organizations/spend_limits` creates an override, using an Enterprise Admin API key that has the `write:spend_limits` scope.